**Q: What's actually inside a Claude skill versus an MCP server?**

According to Anthropic's December 19, 2025 comparison of the two, a skill contains instructions, scripts, templates and assets, while a Model Context Protocol (MCP) server contains tools, resources and prompts. The contents match the roles: skills carry procedural knowledge, and MCP servers provide connectivity to external systems. Some overlap exists, because MCP servers may include tool usage hints and prompts for common tasks. Anthropic says those should stay generic by design, covering how to use the server and its tools correctly. Skill instructions cover how to use them for a given process or in a multiserver workflow.